The hiring-screener skill's rubric reference, in Anthropic's Small Business plugin, asks that the must-have list stay short and honest, at three or four items. Must-haves are requirements whose absence disqualifies a candidate. Its examples are the license the work legally requires, a clean driving record for a driving role, and availability for the actual shift. The reference warns that a nice-to-have mislabeled as a must-have shrinks the field for no reason and disproportionately screens out good candidates from non-traditional paths.